**Quick one: how do admins roll out MCP servers to Claude Code users? Does it depend on whether we use MDM or a settings file?**

There are two routes for managed MCP servers in Claude Code. You can deploy them through a `managed-mcp.json` file, or provide them through the `managedMcpServers` key.

Choosing MDM or a file for your policy doesn't rule out `managed-mcp.json`. It is deployed alongside any of the four delivery mechanisms for managed settings, the policy your organization enforces: server-managed settings, MDM or OS-level policy, a `managed-settings.json` file, or the Windows `HKCU` registry.